When hunting for troublesome data, an economics undergraduate looks only for points far above or below the trend line. Her tutor marked a point as important even though it sat right on the line, and she thinks the tutor made a mistake.

She can test this on an interactive regression canvas that Claude builds in a Claude.ai conversation. In the Claude Academy example, the canvas has an influence toggle that draws a halo around whichever point the fit depends on most. That is a different question from how far off the point is. She places some points, turns on the toggle and drags one point to the edge. The halo grows even when the point sits right on the line. If the canvas that Claude builds for her lacks such a toggle, she can say so and Claude redraws it.